**`tool_use` and `tool_result` blocks**

`tool_use` and `tool_result` are the two block types that carry a tool call on the Claude Messages API. The `tool_use` blocks appear in Claude's response, and the application reads them. For a call that finishes right away, the application replies with a formatted `tool_result` block. As a Python dictionary, such a block names its type, identifies the call through `tool_use_id` and carries the output in `content`:

```python
{
    "type": "tool_result",
    "tool_use_id": tool_use_id,
    "content": output_text,
}
```

Here `tool_use_id` is a variable holding the call's ID, and `output_text` holds the text that the tool produced.